A data analyst at a furniture retailer keeps a text file with his database's table layouts and pastes it into every conversation before asking an AI application for query help. He wants the layouts available as background without giving anything the power to change them.

Resources in the Model Context Protocol (MCP) match that goal. A resource is a passive data source on an MCP server that gives read-only access to information for context. File contents, database schemas and API documentation are typical material, and typical uses include retrieving documents, accessing knowledge bases and reading calendars.

Control of resources sits with the application, which differs from MCP tools, the functions that the model calls. His team would expose the database schema as a resource on its MCP server, and the AI application could then retrieve it and provide it to the model as context.